**How a session recovers from rejected thinking blocks**

A Claude Desktop on 3P user can get a normal reply even after the provider refused the thinking blocks in a request: the session drops the blocks from earlier turns and tries again. This recovery happens when the original status code and error body arrive from the provider without modification. For models with preserved thinking, where such refusals occur, an LLM gateway is therefore required to forward the provider's rejection unchanged.